A toolset call or MCP call that has paused in a Claude Managed Agents (beta) session needs one thing from a C# client: an allow or deny confirmation that carries the call's ID. To spot these calls, read the event's raw permission with `e.EvaluatedPermission?.Raw()`, which can be null, and compare it with `"ask"`. The types to match are `BetaManagedAgentsAgentToolUseEvent` for the toolset and `BetaManagedAgentsAgentMcpToolUseEvent` for MCP. Below, `events` is `client.Beta.Sessions.Events` and `Approve` is your own decision function.

```csharp
string? permission = e.EvaluatedPermission?.Raw();
switch (e.Value)
{
    case BetaManagedAgentsAgentToolUseEvent call when permission == "ask":
        var reply = new BetaManagedAgentsUserToolConfirmationEventParams
        {
            ToolUseID = call.ID,
            Result = Approve(call.Name, call.Input) ? "allow" : "deny",
        };
        await events.Send(session.ID, new() { Events = [reply] });
        break;
}
```